**On-call runbook: a Claude API request blocked by a waiting server tool**

*Alert text:* an API error containing `was found without a corresponding ... block`, where `...` varies.

*What is happening:* the conversation history holds a `server_tool_use` or `mcp_tool_use` block that has no result block. That server tool has yet to run, and the request your service just sent prevents it from running.

*Collect first:* the full error message, the previous response's `stop_reason`, and the bodies of the failing request and the one before it.

Go through the checks in order and act on the first one that applies.

1. **Read the end of the error message.** Look for ``but no `<name>` tool was provided`` or `is not available after the last message`. The placeholder `<name>` is the tool's name, for example `web_search`. Either ending means that the failing request dropped the tool's definition. Resend with the same `tools` array as before. For an MCP tool, resend the same `mcp_servers` too. This check takes precedence whatever the `stop_reason` was.
2. **Was the previous `stop_reason` equal to `tool_use`?** Then the user message carried extra content after its `tool_result` blocks, such as a status note appended by your service. Strip it, leaving one `tool_result` for each client `tool_use` block and nothing more.
3. **Was the previous `stop_reason` equal to `pause_turn`?** Then a user message was added after the paused response. Delete that message, so that the last entry in the request is the paused response itself, sent as an `assistant` message.